**Q: Claude Security keeps scanning as commits land, which is great, but how do I stop the bill from running away, and where can I see what each project is costing us?**

Set a cap, then watch the per-project numbers. Claude Security, in beta on Enterprise plans, can be given its own separate spend limit, which is how you control the cost.

For tracking, go to a project's settings and open Usage. It shows that project's cost for the month to date and broken out per day, so you can spot the days when spend rose. Claude Security is charged at direct token cost, and usage includes scans, writing a threat model, the project chat, and checking fixes.